# Asking for recording status versus listening for it in the Zoom Video SDK for Web

A web app can learn the state of a Zoom cloud recording in two ways. Both appear in the cloud recording guide of the partner-built Zoom plugin in Anthropic's knowledge-work-plugins repository.

**Asking.** The recording client, the object returned by `client.getRecordingClient()`, has a method that returns the current status. The result is compared with three `RecordingStatus` values imported from `@zoom/videosdk`: `RecordingStatus.Recording`, `RecordingStatus.Paused` and `RecordingStatus.Stopped`.

```javascript
import { RecordingStatus } from '@zoom/videosdk';

const status = recordingClient.getCloudRecordingStatus();
```

**Listening.** The `recording-change` event is registered on `client` and delivers changes of state. In the guide's handler, `payload.state` is one of the strings 'Recording', 'Paused' or 'Stopped', and the handler shows a recording indicator, shows a paused indicator or hides the indicator to match.

**Handling both forms.** The guide's example `RecordingManager` class fills its `currentStatus` field first from the method and later from the event. Its `isRecording()` and `isPaused()` checks accept either the string or the `RecordingStatus` value:

```javascript
isPaused() {
  return this.currentStatus === 'Paused' || 
         this.currentStatus === RecordingStatus.Paused;
}
```

`isRecording()` does the same with 'Recording' and `RecordingStatus.Recording`.

**A similarly named event.** `individual-recording-change` concerns consent, which participants must give when individual recording is enabled. Its payload holds `state` and `userId`, and its states differ: 'Ask' means that the host is asking the user to accept individual recording, while 'Accept' and 'Decline' report a user's answer.